**`definition` field of an inline tool change (Claude API, beta)**

`definition` holds the new tool definition inside a `tool_addition` block whose `tool` has type `tool_definition`. Under beta header `inline-tools-2026-09-15`, it replaces the earlier definition of that name from there on, while `tools[]` stays as first sent. The block goes on a system message appended to `messages[]`. During the beta, the computer use and browser use tools cannot be defined this way; they are declared in `tools` and added by reference.

```python
{"role": "system", "content": [
    {"type": "tool_addition", "tool": {"type": "tool_definition", "definition": {
        "name": "get_forecast", "description": "Get 5-day forecast for one city",
        "input_schema": {"type": "object", "properties": {"city": {"type": "string"}}},
    }}},
]}
```